**Total beginner question: our admin says she can see all the keys through the Admin API. Can she just pull one out of there and send it to me so I can call Claude?**

She can't get a working key that way. The Admin API's key endpoints, such as List API Keys and Retrieve API Key, return only a partly hidden hint of a key's secret and never the secret itself.

What you need for calling Claude is a Developer API key, and you get one by creating it on the API keys page of the Claude Console (`platform.claude.com/keys/api-keys`). During creation, the **Linked account** setting decides the type: choose yourself for a personal key, which suits a tool that only you run. Put the secret in the `ANTHROPIC_API_KEY` environment variable, where the SDK and the CLI read it.